**Q: Checking before I export: final chart files for initiating-coverage should be PNGs on a white background, right? Anything else on size?**

Yes on both counts. The output specification for Task 4 (Chart Generation) of the initiating-coverage skill in anthropics/financial-services calls for PNG format, chosen for lossless quality, and a white background for a professional appearance. On size, each chart file should be 6-10 inches wide, described as the standard size for embedding in Word, and rendered at 300 DPI for print quality. The files also have to be ready for immediate embedding in Word, since Task 5 (Report Assembly) places them into the final DOCX report. These rules apply to all chart files, required and optional.